**Threading in `ContextualVectorDB.load_data`**

`ContextualVectorDB.load_data(dataset, parallel_threads=1)` runs the ingestion step of the Claude Cookbook guide "Enhancing RAG with Contextual Retrieval" (September 13, 2024), in which Claude writes context for each chunk. The Python method creates `ThreadPoolExecutor(max_workers=parallel_threads)` and gathers finished results with `as_completed`. The `input`, `output`, `cache_read` and `cache_creation` token counters are shared among threads, so updates happen under a `threading.Lock`.

```python
self.token_lock = threading.Lock()

with self.token_lock:
    self.token_counts["input"] += usage.input_tokens
    self.token_counts["output"] += usage.output_tokens
    self.token_counts["cache_read"] += usage.cache_read_input_tokens
    self.token_counts["cache_creation"] += usage.cache_creation_input_tokens
```